**Why unchanged requests run at a lower effort after a Sonnet upgrade**

Code that never names an effort level gets `high` on Claude Sonnet 4.6, Claude Sonnet 5 and Claude Sonnet 5.5. Point that same Messages API code at `claude-sonnet-5-6` and it still succeeds, but it runs at `medium`. The cause is the default effort, the level used when a request leaves effort out, which Claude Sonnet 5.6 lowers by comparison with those three models. To respond, either try a range of levels or request `high` to keep things as they were.